**Q: Why a hard ban on unsolicited MCP server requests? A gentle deprecation seems kinder.**

SEP-2260, the Model Context Protocol proposal created 2026-02-16, gave two reasons for rejecting soft deprecation, meaning **SHOULD NOT** wording that discourages a pattern but still permits it. First, MCP never intentionally supported servers sending `roots/list`, `sampling/createMessage` or `elicitation/create` requests outside a client request. Second, leaving the behavior ambiguous prevents transport simplification. With a firm **MUST NOT**, future transports can count on sampling and elicitation occurring only within a client-initiated request, and they don't need to support arbitrary server-initiated request/response flows on standalone channels. SEP-2260 is Final and records the design as accepted; the current MCP specification is authoritative for today's requirements.